**Q: If I gave Claude a CSV with the analysis tool on, was it really working through the data, or just reasoning about it abstractly?**

According to Anthropic, it was working through the data. The October 24, 2024 announcement of the analysis tool, the Claude.ai feature for writing and running JavaScript, said Claude "now works more like a real data analyst" when someone needs precise, verifiable answers from data such as CSV files. Anthropic contrasted this with relying on abstract analysis alone. With the tool, Claude could process the data systematically: cleaning it, exploring it and analyzing it step by step until it reached the correct result. That description is Anthropic's claim from launch, when Claude 3.5 Sonnet was the model it cited.